Priya builds a support bot in Python and loads its tool definitions lazily, so the object she passes is a proxy that reports `dict` as its class without actually being a `dict`. Her bot uses message threads in the Anthropic Python SDK, which check `system` and `tools` on each turn. On the second turn she passes an equal proxy, and it is refused.

Upgrading to version 2.21.0 (2026-12-14) of the Anthropic Python SDK addresses this. That release began comparing such an object, whether a wrapping proxy or a lazy one, as a mapping. An equal object passed on a later turn then continues the thread instead of being refused. The change was listed as a performance improvement, because threads also began spending less time checking `system` and `tools` on each turn.